Gareth manages construction projects and wants to understand contract doctrine in his spare time. He isn't enrolled anywhere and isn't sitting any exam, so he expects a tool made for students to lock him out of the useful parts.

The law-student plugin in Anthropic's claude-for-legal repository doesn't restrict him. In its setup interview, `/law-student:cold-start-interview`, he chooses the role "Someone else," and he can use every feature the way a student would: drilling, outlines, writing practice and exam forecasts.

Two things change in framing. First, the skill has Claude present outputs as study material, not as legal advice, because "Learning doctrine is not the same as applying it to your own situation." Second, it has Claude pause if Gareth appears to have shifted from study into a real matter, for example by describing actual dates and filings instead of a hypothetical.